When a member of a Claude for Government organization needs access to different models or a different amount of usage, changing the member's role will not help, since roles such as User or Owner only govern what a person can manage. Which models are available to a member, and how much the member can use them, is determined by another setting: the seat tier.